The Create a version check in Claude Platform's Plugins API ends in one of two actions. Having listed the versions newer than the `latest_version_id` you recorded, look for one that is yours, with a `created_by` that is an `api_actor` carrying your key's `api_key_id`. If you find it, continue with that version. If you do not, send the upload again. One risk remains: the first attempt may be stored after all, and the plugin then holds two identical versions, and a single version cannot be deleted.